**Q: I use the `claude-api` skill in Claude Code to build on Managed Agents. Will it clean up my sessions on its own? I'd rather inspect them afterward.**

It won't remove them unprompted. Claude Code 2.1.300, dated October 14, 2026, changed the `claude-api` skill to leave Managed Agents sessions in place unless you ask to archive or delete them. Your sessions stay where they are, ready for you to inspect. The other side of this is that cleanup waits for your request: when you're finished with a session, tell Claude explicitly to archive it or to delete it, and say which of the two you want.